`~/.claude/settings.json` is the file for one developer's personal Claude Code settings. Whatever it contains applies to every project that developer opens. The file doesn't need to be complete: a key that isn't listed keeps its default value. A file as short as the one below changes the editor mode and the theme and leaves everything else at its default.

```json
{
  "editorMode": "vim",
  "theme": "light-daltonized"
}
```